Once a Zoom Windows Meeting SDK app holds a feature's controller and has written a listener class for its events, the two still have to be connected before the feature is used. For audio, the app attaches a listener derived from `IMeetingAudioCtrlEvent` with `audioCtrl->SetEvent(new MyAudioListener());` and afterwards mutes a user with `audioCtrl->MuteAudio(userId, true);`. The Zoom plugin in Anthropic's knowledge-work-plugins repository describes this register-then-call order as the third and final step of the SDK's pattern, with the registration written generically as `controller->SetEvent(listener)`.